**Adding a second server to a running tunnel**

Say you expose another Model Context Protocol (MCP) server through a tunnel that is already live. Setting up OAuth on it is your job, as it is for every server, and so is limiting network access to it and to the proxy. The same team keeps the server certificate managed and renewed ahead of expiry, and reports any suspected breach to Anthropic. These duties sit in your organization's part of the shared responsibility model for MCP tunnels, a research preview on Claude Platform.